**None of the provider drivers fit our in-house browser automation layer. Is there a supported way to plug our own code into Claude's browser use tool?**

Yes. The Anthropic Python and TypeScript SDKs include a browser toolset class, currently in beta, named `BetaAbstractBrowserToolset20260801`. Subclass it to write a driver, the code that operates the browser. Implement a member method for each action you support, such as `navigate`, `screenshot`, and `left_click`, and add the browser state report that every driver needs. Each member hands the real work to your backend, meaning your own wrapper around a browser automation library such as Playwright. The SDK runs the checks you configure, sends each passing call to your driver, and builds the `tool_result`.

```python
from anthropic.tools.browser import BetaAbstractBrowserToolset20260801

class MyBrowser(BetaAbstractBrowserToolset20260801):
    def __init__(self, backend, **options):
        super().__init__(**options)
        self.backend = backend
    # add _browser_state, navigate, screenshot, left_click
```